The portfolio-rebalance-review skill in Anthropic's Claude for Financial Advisors plugin requires every drift, risk and concentration figure to carry its governing reference, meaning the reference the figure is measured against. That reference is named once, in the form of the review's Data Note, and then reused everywhere. Figures are framed within or outside it, never as good or bad. Where no reference exists, the figure reads "no stated reference on file".